**Claude Opus 4.8 on claude.ai clearly has some built-in instructions. Those are confidential, right? I assume Anthropic keeps them hidden.**

They aren't hidden. Anthropic publishes the system prompt, the standing instructions the model is given, that Claude Opus 4.8 uses on claude.ai and in the Claude apps. It sits in the system prompts release notes of the Claude Platform documentation, and this link goes straight to the entry for that model:

https://platform.claude.com/docs/en/release-notes/system-prompts/overview#claude-opus-4-8

Keep the scope in mind while reading. The published text is described as the prompt for claude.ai and the Claude apps, so treat it as a record of how Claude Opus 4.8, a legacy model released May 28, 2026, is set up in those products.